Preparing a board memo, an AI governance lawyer has a system recorded as high-risk with her company as deployer, and she asks Claude to just look up the list of duties for that combination. The `/ai-inventory` skill, in the ai-governance-legal plugin of Anthropic's claude-for-legal repository, tells Claude not to declare EU AI Act obligations from a table. The inventory stores role, tier and the basis for each, with no hardcoded table that maps role and tier to obligations.

When she asks, Claude does the analysis in conversation, tagged `[verify]` so that she checks it. Anything that needs a formal record is routed to `/aia-generation`, the plugin's skill for producing an impact assessment. The skill calls this deliberate: article mapping is complex, the Act is phasing in through 2027, and "Confident-and-wrong on a compliance obligation ends up in a board memo."